The LlamaParse plugin in the Claude marketplace connects Claude to the LlamaParse document service, and seven of its tools relate to uploads, directories, and projects:

- `getUploadUrl`
- `uploadFileByUrl`
- `createDirectory`
- `addFilesToDirectory`
- `listDirectories`
- `listDirectory`
- `getUserProjects`

Note that `listDirectories` and `listDirectory` are two separate tools whose names differ only in the plural.